A bookkeeper wants TRES Finance to sync a wallet on Polygon from the first day of 2025 onward and is unsure how to write the date so the API accepts it in the expected form.

According to the tres-settings-management skill in the TRES Finance plugin for Claude Code, DateTime values passed to the `setPlatformSettings` mutation must be ISO 8601 with a timezone. A bare date is not the required form. The value includes the time and the offset, as in `"2025-01-01T00:00:00+00:00"`. The sync start date is the field `minLastSyncedAt`, so the call looks like this, with `{id}` standing for the wallet's internal account ID:

```graphql
setPlatformSettings(platform: POLYGON, internalAccountId: {id}, minLastSyncedAt: "2025-01-01T00:00:00+00:00")
```

The same format rule applies to other DateTime values given to that mutation.